The Claude Code extension for VS Code does not keep a login separate from the Claude Code CLI, the command-line version of Claude Code. The two share one saved login. To see which account that login belongs to from inside the editor, type `/` in the chat panel's prompt box and select **Status**.